A senior epidemiologist notices that two of his trainees ask an AI nearly the same question and get results of very different quality. He also worries that they are starting to accept its conclusions instead of reasoning for themselves. The team uses several AI tools, so advice tied to one product would not go far.

"Build good habits for working with AI," a section of the Claude Academy course AI Fluency for Scientists (beta), starts from the idea that how a person works with an AI affects the result as much as what they ask for. It teaches seven habits that apply to any task and any AI tool. Trainees who complete it get better results while the thinking and the decisions stay theirs, which keeps them in control of their work.